The interaction test is how the clinical-trial-protocol skill in Anthropic's life-sciences repository checks whether a treatment effect differs between subgroups. It adds a treatment × subgroup term to the regression model:

```
Outcome = Treatment + Subgroup + Treatment×Subgroup + [Covariates]
```

P < 0.10 for that term is considered suggestive of interaction, a more lenient level than 0.05 because power is low. Forest plots accompany the test. They display each subgroup's effect (mean difference, odds ratio or hazard ratio) with a 95% confidence interval next to the overall effect, so that consistency can be assessed visually.